The form at https://claude.com/form/mcp-tunnels is where developers request access to a Claude API feature for reaching Model Context Protocol (MCP) servers that run inside a private network. It is offered as a research preview, its beta header is `mcp-client-2026-11-21`, and it is not eligible for zero data retention (ZDR). The feature is called MCP tunnels on Claude Platform.